**Which line of stdout becomes the worktree path**

When a shell script creates a worktree for Claude Code, the last non-empty line it writes to stdout is taken as the directory path. A banner that the shell prints at startup does no harm because it comes earlier, and ANSI escape codes are removed before the line is read. Progress messages and tool output belong on stderr so they don't interfere:

```bash
echo "preparing working copy" >&2
echo "$DIR"
```

This convention applies to WorktreeCreate command hooks, those declared with `type: "command"`.